Retry logic for the beta Claude Tag API, which only Claude Enterprise organizations can use, can resend nearly any change without harm, because the second request leaves the resource as the first one left it. A script that loses its connection while attaching a Claude Tag Bundle can simply attach again and will receive `200` along with the existing Bundle target. One change falls outside this guarantee: creating a Bundle, where a repeat makes a second Bundle.